**If the newest Mythos isn't offered for async tools on AWS, can I step back to an older Mythos version there?**

An older version won't help. Claude Platform on AWS lists no Mythos model for async tools in Claude Managed Agents, so Claude Mythos 5.2, Claude Mythos 5.1, and Claude Mythos 5 are all absent. Async tools are the beta feature that lets an agent keep working and replying while its tool calls run.

To pair any of those three Mythos models with async tools, use the Claude API or Claude Models on Google Cloud (Anthropic managed). Both list all three in beta. If staying on Claude Platform on AWS matters more than the model, pick one that it does list for the feature, such as Claude Fable 5.2, Claude Opus 5.6, or Claude Sonnet 5.6.